**Q: I've typed every `client.beta.messages.batches` call in my TypeScript project as returning `BetaMessageBatch`. Surely that holds for listing, deleting and fetching results too?**

It doesn't. In the Anthropic TypeScript SDK's beta namespace, each of those three methods has its own return type:

```ts
client.beta.messages.batches.list({ ...params })
// BetaMessageBatchesPage
client.beta.messages.batches.delete(messageBatchID, { ...params })
// BetaDeletedMessageBatch
client.beta.messages.batches.results(messageBatchID, { ...params })
// BetaMessageBatchIndividualResponse
```

The `list` method calls GET /v1/messages/batches and gives back a `BetaMessageBatchesPage`. Deleting goes through DELETE /v1/messages/batches/{message_batch_id} and yields a `BetaDeletedMessageBatch`. Results come from GET /v1/messages/batches/{message_batch_id}/results, typed as `BetaMessageBatchIndividualResponse`. `BetaMessageBatch` is the right annotation for `create`, `retrieve` and `cancel`.